**What the Claude Code auto mode classifier focuses on**

The auto mode classifier is the model that checks actions before they run when Claude Code is in auto mode, the permission mode that skips routine approvals. Its attention goes to the things you would want a person to stop:

* `curl | bash`
* Production deploys and migrations
* Force pushes over other people's work
* Sensitive data sent to external endpoints
* Actions that appear to be driven by content Claude read rather than by you